When an edit between two requests would cost a Claude Mythos 5.1 conversation its `thinking` blocks under the Claude API's preserved-thinking check, a developer needs the type of edit and its location. The Python script `prefix_diff.py` supplies both with each `MISMATCH`: an attribution line giving the site and first changed character, and a verdict such as `kind=system_changed; pattern=system_rerendered; sections=system; changed_validated=system.0`. If the API's own header disagrees with the script's `pattern`, trust the header, because `pattern` is only a guess phrased in the API's words.